Ravi, a senior engineer, got his agent working by editing a single settings file, and that bothers him. He wants to see where his choices turn into something that the SDK understands.

In Anthropic's Agent SDK workshop (`anthropics/agent-sdk-workshop`), the breakouts are exercises where you list component picks and a system prompt in `config.py`, and they all run on a shared framework in `_shared/`. The place for Ravi to look is the function `_build_options()` in the Python file `_shared/agent_base.py`, which translates a breakout's config into SDK options. It follows the same pattern as `build_options()` in `01-guided-demo/agent.py`, from the workshop's guided demo. The breakout function's name begins with an underscore and the demo's does not. The workshop suggests comparing the two as a way to understand the plumbing for anyone who finishes early.